`scan_failed` is sent with status `400` by the Claude Enterprise Plugins API when a plugin version's content scan blocks that version. A blocked version cannot be served to members. One way forward is to choose another version. The code differs from `scan_pending` (409), which means only that the scan is still processing and the request can be retried when it finishes.